A podcast hosting company names every Helm release after the owning team. A developer there is about to install the chart that connects Claude to her MCP servers under such a name, and she is tempted to copy `mcp-tunnel-setup` into her identity rule.

That name is the setup ServiceAccount for release `mcp-tunnel`. In the Anthropic Helm chart for MCP tunnels on Claude Platform (research preview), the setup component runs under its own ServiceAccount in the release namespace, and the name follows Helm's `fullname` convention. The subject of the Workload Identity Federation rule used for programmatic access names this account. For any release name other than `mcp-tunnel`, she confirms the name before creating the rule:

```bash
helm template <release> ... | grep -A2 'kind: ServiceAccount'
```

Here `<release>` is her release name and `...` stands for the chart arguments.